**Financial impact, strategic benefit and market position: three views of AI value**

Anthropic's Enterprise AI Transformation Guide tells organizations to build a comprehensive return-on-investment (ROI) framework for AI that captures value beyond simple cost savings. It describes two categories inside that framework, and it separately recommends an outward comparison with the market.

| View | What the guide says to look at |
|---|---|
| Financial impact | Hard savings from reduced headcount needs, vendor costs or operational expenses; productivity gains measured as time saved and output increased |
| Strategic benefits | Faster time-to-market for new products; improved decision quality from better data analysis; enhanced employee satisfaction from eliminating tedious work |
| Industry benchmark | Where the organization's AI maturity ranks against the rest of its market |

The first two rows carry the same weight. The guide grants that financial impact matters, and then calls the strategic benefits "equally important." An ROI framework limited to savings and productivity would leave out product speed, decision quality and employee satisfaction.

The third row differs from the others because its reference point lies outside the company. To find where they stand, organizations are advised to partner with industry groups, consult analyst reports or engage peer networks. The guide mentions adoption velocity and ROI per use case as measures on which a company might be outpacing competitors, and says that knowing this validates the strategy and identifies areas needing acceleration.